During code review on a podcast-transcript publisher, one engineer argues that limiting the stored key to headers makes the list of permitted destinations redundant. A colleague isn't sure.

The two settings answer separate questions. On a Claude Managed Agents (beta) `environment_variable` vault credential, where a placeholder is replaced by the real secret as requests leave the sandbox, `networking.allowed_hosts` decides which hosts receive the substitution, and `injection_location` decides which parts of the request receive it. They are independent, so neither one stands in for the other.

```json
{
  "networking": {"type": "limited", "allowed_hosts": ["api.notion.com"]},
  "injection_location": {"header": true}
}
```

On create, these `auth` fields restrict the secret to headers of requests bound for `api.notion.com`. The credential's `allowed_hosts` doesn't grant network access; the session's environment must allow that domain as well. This credential type isn't yet available with self-hosted sandboxes.